**`changedFiles`, `files`, and `moreFiles` in `bashEditDiff`**

These three fields of `tool_response.bashEditDiff` tell a Claude Code `PostToolUse` hook what a Bash command changed in a Git repository (best-effort public beta, v2.1.269 or later).

* `changedFiles`: an array of absolute paths, at most 200, present whenever `files` holds a diff or `moreFiles` is above zero.
* `files`: diffs of up to 5 changed files, for display, shaped like `[{"filePath": "/path/to/src/app.ts", "hunks": [...]}]`. `created` or `deleted` is `true` for a file the command added or removed.
* `moreFiles`: the count of changed files with no diff in `files`.